# Decision Guide: Tempting Shortcuts During Report Assembly

Task 5 (Report Assembly) is the step of the initiating-coverage skill in which Claude builds the final DOCX equity research report. The skill belongs to the equity-research plugin in Anthropic's financial-services GitHub repository. Its workflow answers several choices that arise partway through a long document.

**Tokens are running low. Should the remaining content be shortened?**
No. The workflow anticipates a shrinking supply of tokens, the units of text a model processes, and calls it expected and acceptable for Task 5. Claude is instructed to continue and to use as many tokens as a complete, professional report needs.

**Could an outline or a summary stand in for now?**
No. According to the workflow's final reminder, the deliverable is the "FINAL PUBLICATION-READY REPORT". A draft, a summary and an outline are each explicitly excluded.

**The Task 1 company research is long. Can it be condensed?**
It cannot. That research, called the "Company 101" content, runs to 6-8K words, and Claude is told to copy all of it into the report verbatim.

**Is a selection of the best charts enough?**
The instruction covers every chart. Task 4 supplies 25-35 of them, and all are to be embedded throughout the document. Grouping them at the end is listed as a pitfall, as is merely referring to a chart without placing it in the file.

**Can the report point readers to the financial model in place of a table?**
Claude is told to extract each table and include it, with a minimum of 12-20 tables. The line "See financial model for details..." appears on the workflow's list of things never to write.